A freelance marketing consultant relies on more than ad accounts. She checks site analytics, search data and tracking tags, looks at what competitors advertise, and reviews campaign results. She wants to know whether a search ads plugin reaches into those areas too.

The tool list for Adspirer Search Ads on the Claude marketplace includes six tools whose names match that work:

```
google_analytics
google_search_console
google_tag_manager
competitor_ads_research
audit_conversion_tracking
get_campaign_performance
```

Three of them, `google_analytics`, `google_search_console` and `google_tag_manager`, are named for Google products other than Google Ads. Two others correspond to functions that the Adspirer listing describes: `competitor_ads_research` to its competitor ads research, and `audit_conversion_tracking` to its audits of conversion tracking, the measurement of actions taken after an ad click. The sixth, `get_campaign_performance`, is named for campaign results.